Cache hit rate, the share of cache lookups that succeed when prompt caching is used, varies widely in Claude's Message Batches API. Users typically see figures from 30 percent up to 98 percent. Where a workload falls in that span depends on its traffic patterns. The range is wide because batches process requests asynchronously and concurrently, so the API offers cache hits only on a best-effort basis.